A streamed tool call whose parsed arguments fail validation still gets an answer, even though the tool never runs. In a Python manual loop for the Claude API, the answer is a `tool_result` block matched to `block.id` and flagged `is_error: True`. Its content serializes the rejected arguments with `json.dumps`, then serializes them again inside an object keyed `INVALID_JSON`.

```python
for block in tool_uses:
    args = block.input
    if not isinstance(args, dict):  # plus required-field checks
        tool_results.append({"type": "tool_result", "tool_use_id": block.id, "is_error": True,
                             "content": json.dumps({"INVALID_JSON": json.dumps(args)})})
        continue
```